**Wrapping `connect` in a subprocess for my deploy tool**

*My plan is to spawn `ant beta:sessions connect` from a background program, capture the output and feed it text. Good idea?*

Choose different commands for that job. `ant beta:sessions connect` (`ant` CLI 1.32.0 or later) needs an interactive terminal unless you pass `--web`, and `--web` opens the session viewer in a browser, which doesn't help a background program.

For scripts and automation against a Claude Managed Agents session, the `ant` CLI has a pair of event commands: `ant beta:sessions:events stream` and `ant beta:sessions:events send`. Have your deploy tool stream events with the first and send them with the second, and keep `connect` for the times a person is at the keyboard.